Tunnels API keys used in a Helm install of a Claude Enterprise MCP tunnel are recorded by Helm in its release history Secrets. Until the key is revoked, it can be recovered from the cluster. For an organization migrating from the research preview, revocation is therefore due at two moments: before the migration starts, if the tunnel was installed with such a key, and again following each later use of one. An Owner (Owner or Primary Owner) performs the revocation.